The SEP index of the Model Context Protocol (MCP) lists 46 Specification Enhancement Proposals (SEPs), the documents that propose major changes to MCP. Of these, 45 have the status Final, meaning finalized with the reference implementation complete, and 1 has the status Accepted, meaning accepted and awaiting a reference implementation. Each entry is typed as Standards Track, Extensions Track or Process. The single Accepted entry is SEP-3398 "Release Cycle Updates", a Process proposal created 2026-09-17.